To find out which slides in a deck mention pricing, or how two spreadsheet tabs differ, a user can ask Claude and leave the file untouched. The reply cites where the information came from. The same sidebar gives access to the connectors the user's organization has previously configured in Claude. Both abilities belong to Claude for Google Workspace, the Docs, Sheets, and Slides extension in beta on Pro, Max, Ultra, Team, and Enterprise plans.